Preparing a group build, confirming it and getting its status are the actions in the tool names `prepare_group_build`, `confirm_group_build` and `get_group_build_status`. Along with `get_group_insights_playbook`, `search_groups` and `search_actionable_groups`, they make up six group tools out of the 24 tools listed for Unwrap, the customer feedback plugin in the Claude marketplace.